A secret that sits in a field not marked sensitive can reach a debug log in readable form, and so can one quoted in an error message. That's possible because `anthropics/anthropic`, Anthropic's Terraform provider, redacts only certain things in the API requests and responses it logs: schema-marked sensitive fields and the credentials it uses itself. Any log produced with `TF_LOG_PROVIDER=DEBUG` therefore needs a review for leftover secrets before anyone else receives it.